The PDF Viewer plugin in Anthropic's knowledge-work-plugins GitHub repository, which opens PDFs in an interactive viewer for annotating, form filling and signing, lists two requirements. One is Node.js at version 18 or later (`Node.js >= 18`). The other is internet access, which applies to remote PDFs such as papers from arXiv or bioRxiv.